**Q: Could a contributor edit our classifier's prompt in their own branch so that Claude Approvals rates their PR "low risk"? And can I try a new prompt by pushing it to my PR?**

A pull request's own copy of a classifier doesn't run, so neither works. Claude Approvals, in public beta for Team and Enterprise plans, runs the default branch's copy of the definition (`def.yml`) and the prompt. The files in the classifier's folder, `.claude/classifiers/<name>/`, are also protected files.

To check a classifier's answers before you merge it, test it on past pull requests.

One route for influence remains: a run reads text that the pull request's author wrote, and that text can try to steer the answer. On paths that matter, ask for a person in a rule that reads no classifier.